**Our legal team reviews everything in Relativity. Do we have to copy Claude chats out by hand and reformat them?**

No. RelativityOne lets legal, compliance, and security teams collect Claude Enterprise data directly from Claude by way of the Claude Compliance API. The collection covers conversation prompt and response data such as chats, uploaded files, and projects. That data is automatically mapped, preserved, and processed into a reviewable format, which includes normalization into Relativity Short Message Format (RSMF). Reviewers can analyze conversational evidence with full context, and the metadata and transparency required for defensibility are maintained.

This applies to Claude Enterprise. For Claude Platform, the Compliance API does not provide prompts or model responses.